Exchanging messages between a Zoom App's main client instance (`inMainClient`) and its meeting instance (`inMeeting`) requires action on each side: each instance makes the connection call on its own. The pre-meeting settings example in the Zoom plugin's zoom-apps-sdk skill therefore has the call in both branches, and the call in question is `await zoomSdk.connect()`. Here `config` is the object returned by `zoomSdk.config()`:

```javascript
if (config.runningContext === 'inMainClient') {
  await zoomSdk.connect();
}

if (config.runningContext === 'inMeeting') {
  await zoomSdk.connect();
}
```